**Giving the `post-session` hook more time on a Claude Code self-hosted runner**

*My cleanup hook needs about three minutes. What's the time limit, and does it apply when the runner itself is shutting down?*

The default budget is `60` seconds, and it applies to the `post-session` lifecycle hook on every session end, runner shutdown included. Raise it with `--post-session-hook-timeout-sec <n>`. The flag takes seconds, while its environment variable, `SELF_HOSTED_RUNNER_POST_SESSION_HOOK_TIMEOUT_MS`, takes milliseconds. Either line below gives the hook three minutes:

```bash
--post-session-hook-timeout-sec 180
SELF_HOSTED_RUNNER_POST_SESSION_HOOK_TIMEOUT_MS=180000
```

Writing `180` in the variable would mean 180 milliseconds. This setting belongs to the self-hosted runner, the process that executes Claude Code cloud sessions on your hosts; self-hosted environments are in public beta on Team and Enterprise plans.